An urgent fix and a routine feature shouldn't go through identical gates, thinks Kwame, who is on call for a booking service. Neither should ship with failing tests.

The conditional deploy slash command shown in the command-development skill's `advanced-workflows.md` reference (plugin-dev plugin for Claude Code) writes such rules directly into the command. It checks three conditions, with `$1` holding the environment argument:

```markdown
1. Branch status:
   - If main/master: Require approval
   - If feature branch: Warning about target
   - If hotfix: Fast-track process

2. Tests:
   !`npm test`
   - If tests fail: STOP - fix tests first
   - If tests pass: Continue

3. Environment:
   - If $1 = 'production': Extra validation
   - If $1 = 'staging': Standard process
   - If $1 = 'dev': Minimal checks
```

Kwame's hotfix branch is fast-tracked, while main or master requires approval. Failing tests stop the workflow so that they can be fixed first, and a 'production' target gets extra validation.